**Keeping new code consistent with the rest of a project**

If code written by Claude Code should fit in with what is already in the repository, tell it which existing piece to imitate. That piece can be a file, a test, or a pattern. Someone building a settings screen could send `add a settings page that follows the same layout as the profile page`, which gives Claude Code a concrete layout to match. In the Claude Code prompt library, this technique goes by the name "Point at a reference."